**Q: Picking a model. I need one that lets my app add system instructions in the middle of the `messages` array. Full list, please?**

In the Claude API, these models accept `role: "system"` messages inside `messages[]`:

- Claude Opus 4.8, Claude Opus 5, Claude Opus 5.5, Claude Opus 5.6
- Claude Fable 5, Claude Fable 5.1, Claude Fable 5.2
- Claude Mythos 5, Claude Mythos 5.1, Claude Mythos 5.2
- Claude Sonnet 5.5, Claude Sonnet 5.6
- Claude Haiku 5.5

None of them needs a beta header for this. Claude Sonnet 5 is excluded and takes operator instructions through top-level `system`. The model is only half of the check, because availability depends on the platform as well. Confirm both the model ID and the platform before sending such a message.